Reviewing a colleague's pull request, a senior engineer at a luggage brand sees a Claude API prompt that reads, in full, "Categorize this email." She wants a checklist for what a routing prompt should contain. Anthropic's example ticket routing prompt supplies one, with five key components:

1. The ticket text, inserted into `<request>` tags.
2. A clearly defined role: Claude acts as a classification system that determines the customer's core intent and needs.
3. Output format instructions: a one-sentence summary inside `<summary>` tags, followed by the label inside `<intent>` tags.
4. The valid intent categories, which in the example are `Support, Feedback, Complaint`, `Order Tracking`, and `Refund/Exchange`.
5. A few examples, known as few-shot prompting, that show how the output should look and improve accuracy and consistency.

Her review comment asks the colleague to add all five before the prompt handles real luggage complaints.